Claude Corps, Anthropic's fellowship program for nonprofits, has a two-part goal. The first part is to amplify the work that nonprofits are already doing. The second is to equip the next generation of talent to put AI to work for the greater good. Anthropic notes that many nonprofits want to do more with AI, while not all of them have the resources or support to realize its benefits on their own.